**I keep seeing "Claude in Chrome" mentioned. What is it, and is it safe to let it loose on websites?**

Claude in Chrome is a browser extension that lets Claude read, click, and navigate websites alongside you. You can start its tasks from three places: the side panel in your Chrome browser, Claude Cowork, or Claude Code.

On safety, treat it with care. The extension lets Claude interact directly with websites on your behalf, and although Anthropic has enhanced it with safety classifiers, it is still risky. Those classifiers don't remove the risk, so read Anthropic's "Use Claude in Chrome safely" guidance before you use the extension.